An analyst at a real estate agency maintains a plugin that drafts property listings. His newest version was checked and rejected, and he wants to know what was objected to and what his choices are.

The answer is in the version's `content_scan` object, read through the Plugins API on Claude Platform. When the scan is `completed` with `fail`, the `reason` field gives the main concern that the content scan found. He should confirm the status first, since `reason` means something else on an `errored` scan.

Two paths are open from there. He can change the files to address the concern and store a new version. If the agency decides to accept the concern instead, the route is allowing the failed scan in claude.ai.